The Zoom plugin's Quality Management reference, `quality-management.md` in Anthropic's knowledge-work-plugins repository, does not list OAuth-style scope names beside its endpoints and instead gives a warning about them. It notes that scope names for the Zoom Quality Management API are defined per operation and frequently use granular scope names. Its advice is to check the Zoom API Hub operation page for the exact scopes before implementation.